`quickdesign video subtitle` is the command that the `quickdesign` skill has Claude run after generation when a video needs burned-in captions.

```
quickdesign video subtitle
```

It calls a dedicated subtitle endpoint that runs real ASR (automatic speech recognition, from ElevenLabs) and renders accurate karaoke-style captions. The skill says never to let the video model, by default `seedance-2.0-r2v`, burn its own captions via the prompt, because those captions hallucinate.